Getting Claude to appear inside an Office app starts with an installation, and the route depends on the app. For Outlook there is a separate listing called Claude for Outlook, distinct from the setup that covers Excel, PowerPoint and Word. Where an IT team manages add-ins, that team is the one to ask about the Claude add-in for Microsoft 365.